# Messages, interrupts and closed calls in Managed Agents async tools

In a Claude Managed Agents session created with async tools enabled, the agent can have scripts open whose tool calls are still in progress. A client can intervene in several ways, and each reaches different things.

A `user.message` is the lightest. The API accepts it even at `requires_action`, the stop reason for an idle that waits on the client, and a `system.message` may follow it in the same request. Open calls are neither answered nor cancelled by it, except after some stops. Pairing it with a `user.interrupt` in one request at `requires_action` returns a 400.

A `user.interrupt` ends every script on the threads it reaches. Whenever the server ends a script, whether at an interrupt or because the agent ended it, the script's open calls are closed. Removing a tool from the primary thread's agent is narrower: the waiting call to that tool closes and its script continues. In each case the server writes an error result and disregards an answer that comes later. For a custom tool, the client sees a `user.custom_tool_result` it didn't send.

Interrupts matter after refusals and errors, which can halt the agent and leave its scripts open. Clients learn of these from `session.error` events and from `stop_details.type` equal to `refusal` on an idle, `requires_action` idles included. No other event reports a refusal, and the idle isn't guaranteed, so a silent `running` session can need a message or an interrupt.

An interrupt has limits. In a cloud environment, a process that a `bash` call left in the background can outlive it. That process doesn't keep the session `running`, and it can stop when the sandbox receives no calls for a few minutes.